**The supported-levels list is not the whole rule**

A Claude model's list of supported effort levels says which values of `output_config.effort` the model has, but it does not guarantee that a given request will be accepted. Some `thinking` settings reject the top effort levels, and the Claude API answers such a request with a 400 error. To find the usable levels, look at two things together: the model, and the `thinking` setting that the application's code actually sends.